A copy launched straight from the download is unable to update itself, which is why Claude Duet for Mac asks to be moved to Applications in that situation. The user clicks "Quit and show in Finder" and drags the app into Applications, or into their home folder when the Mac demands an administrator's password, and then reopens it. The normal installation order is to open the downloaded file, drag Claude Duet into Applications, launch it from that folder, and sign in.